The in-chat preview of a PDF form created by Claude shows the visual design of the form. Testing interactivity requires downloading the actual PDF. Before distributing an interactive form, the user should open the downloaded file, click the fields, try the dropdowns and check the tab order to confirm that everything works correctly for the people who will fill it out.